**Q: Claude built me a spreadsheet in a chat. If I delete that chat, or our retention policy does, do I lose the spreadsheet as well?**

That depends mainly on when Claude gave you the file. In the new unified Claude experience on Enterprise plans (Chat and Cowork unified), almost all files that Claude gives you in a conversation on or after October 8, 2026, such as documents or spreadsheets, are deleted along with that conversation. This includes deletion under your organization's retention period.

The exception is a file that another conversation or project in your organization uses, which isn't deleted with the conversation. Files older than that date may remain after their conversation is deleted.